Diego teaches a programming workshop and wants Claude Code on the lab machines to stop fetching feature flags, the switches Claude Code retrieves to turn features on or off. He wants to leave telemetry running as it is.

Claude Code 2.1.319 added the `CLAUDE_CODE_DISABLE_FEATURE_FLAGS` environment variable for this. It stops feature-flag fetching without turning off telemetry, and every flag then uses its built-in default. Diego sets it on the lab machines.

One related change in 2.1.319 affects him if students use auto mode. With feature flags off, tool calls the server can't check are asked about or denied, with no fallback to the built-in classifier. Setting `CLAUDE_CODE_AUTO_MODE_SERVER=0` keeps the built-in classifier in use, and Bedrock, Vertex and Foundry are unchanged.